The `period` argument appears in two Spend Limits API methods of the Python SDK, and its shape is different in each. On `client.beta.organization.spend_limits.effective.list`, which reads the caps that apply to Claude Enterprise members, it is a filter passed as a list. On `client.beta.organization.spend_limits.set`, which writes one member's cap, it is a single string.

```python
client = anthropic.Anthropic()

client.beta.organization.spend_limits.effective.list(
    user_ids=["user_01AbCdEfGh"], period=["monthly"]   # list
)

client.beta.organization.spend_limits.set(
    scope={"type": "user", "user_id": "user_01AbCdEfGh"},
    amount="500000",
    period="monthly",                                  # string
)
```